The "Where your code goes" paragraph in the Claude Code communications kit's launch announcement describes data handling. It states that Claude Code runs on the user's machine and talks directly to Anthropic's API, with no third-party servers in the loop. It adds that Claude Code asks before editing files or running commands. The training statement carries a condition: under the organization's Enterprise agreement, Anthropic does not use its code or prompts to train models. The paragraph closes with links to Data Usage and Security details.